`inferenceCredentialHelper` is the key set by the **Helper script** field when Claude Desktop on 3P connects to Claude Platform on AWS through a helper script, a script on each device that prints the API key. Its value is the script's absolute path. A second, optional key, `inferenceCredentialHelperWindows`, is set by **Helper script (Windows)** and holds the absolute path on Windows devices. Use that second field for the Windows path when the script runs on both macOS and Windows.